Devon maintains a chat bot that posts each new message from Anthropic into his team's operations channel. Lately the same message has appeared twice, and the logs show the API returning items stamped a little earlier than the time his bot asked for. He suspects a bug.

This is intended behavior of List Review Notices (`GET /v1/compliance/review/notices`) in the Claude API's beta Compliance API. The `created_at[gte]` filter returns notices created at or after the given time, and it also returns notices slightly older than that time, so that a poll misses no notice.

The fix belongs in the bot. Every notice has a unique `id` (`rvn_...`), and a polling client matches results by that `id`. Devon keeps the IDs he has already posted, skips any that reappear, and continues to poll with `created_at[gte]`.